Hana publishes a flight-search tool on a Model Context Protocol (MCP) server and marked two parameters to be copied into HTTP headers, labeling one `Airport` and the other `airport`. The tool has since vanished from her HTTP client's tool list.

Those labels are values of `x-mcp-header`, the `inputSchema` annotation that builds an `Mcp-Param-{name}` header. In MCP revision 2026-07-28, each value:

- MUST NOT be empty.
- MUST match HTTP field-name token syntax (`1*tchar`, RFC 9110 Section 5.1).
- MUST NOT contain control characters, including CR (`\r`) or LF (`\n`).
- MUST be case-insensitively unique among all `x-mcp-header` values in the tool's `inputSchema`.

Hana's labels differ only in case, so they break the last rule, and Streamable HTTP clients must exclude such a tool from `tools/list`. Renaming them `From-Airport` and `To-Airport` removes the collision.